**`get_status` right after spawning**

`get_status` is a subagent tool, taking no input, that the Claude Cookbook recipe "Async multi-agent orchestration" (June 2026, Anthropic Python SDK) gives to the lead agent. It reports each helper's status, described as active, idling, done or crashed. In the sample run, with `MODEL = "claude-opus-4-8"`, the lead called it directly after `create_subagents` and found all three helpers active, because the spawn call returns immediately while helpers run concurrently in the background.

```
[lead] get_status({}) → helper1: active helper2: active helper3: active
```